`ListConnectors`, the connector registry that Claude can query, is treated with caution by the alts-brief skill in Anthropic's Claude for Financial Advisors plugin. The skill says it can answer "No installed connectors found" even in a session with several live, working connectors, and that in some clients it renders a user-facing card rather than returning any data. In the skill's words, "it explains a gap, it never establishes one". An empty result is therefore read as unknown and never as "nothing is connected".